Ingrid, a novelist who drafts with Claude in the Desktop app's Code tab, would like replies set in Garamond, her favorite typeface.

A Claude Code mod, a plugin that passes a message `style` object to `$.theme.set`, can change the font but can't name a specific typeface. `fontFamily` is a one-item list whose item must be `sans`, `serif`, `mono`, `cursive`, or `code`, where `code` is the app's code font. `$.theme.set` rejects any other value, so Ingrid picks `serif`:

```javascript
const style = {
  Text: { fontFamily: ['serif'], fontSize: 15, lineHeight: 22 },
}
```

The full set of text properties is `color`, `fontFamily`, `fontSize`, `fontWeight`, `italic`, `letterSpacing`, and `lineHeight`. The style requires Claude Code v2.1.329 or later in the Code tab. Messages in the terminal, VS Code extension, and mobile app stay unstyled.